A surveying firm's developer is writing the setup guide for an agent whose tool calls are gated by approval rules. Colleagues keep asking where it can be deployed, whether it is a finished release, and whether old session logs clear themselves.

The agent uses Claude Managed Agents and its permission policies, which are in beta under the header `managed-agents-2026-04-01`. The beta is available on the Claude API, Amazon Bedrock, Claude Platform on AWS, and Claude Models on Google Cloud (Anthropic managed). Some behavior differs on Amazon Bedrock, including the default policy for a toolset sent without one.

Transcripts don't clear themselves. Sessions are stateful resources, and their transcripts persist until you delete them. The feature isn't eligible for zero data retention (ZDR), except for self-hosted Managed Agents under Legacy ZDR.